# How to apply claude.ai server-managed settings to a Claude Code CI job

Server-managed settings are the Claude Code configuration that Owners on Claude for Teams and Claude for Enterprise set in claude.ai Admin Settings. A CI job that authenticates with the company's Claude Console API key doesn't get them. A session receives the settings of whichever organization owns its credential, and that key belongs to the Console organization where it was created. The Console organization is distinct from the claude.ai Team or Enterprise organization.

## Option 1: switch the job to an OAuth token

1. Generate a token and authorize it for the Team or Enterprise organization:

   ```bash
   claude setup-token
   ```

2. Set the token in the job's environment and remove any credential that takes precedence over it, such as `ANTHROPIC_API_KEY`:

   ```bash
   export CLAUDE_CODE_OAUTH_TOKEN="<token>"
   unset ANTHROPIC_API_KEY
   ```

3. Confirm that the runner can connect to `api.anthropic.com`, which delivery requires.

Skip this option if the job runs with `--bare`. Bare mode never reads `CLAUDE_CODE_OAUTH_TOKEN`.

## Option 2: put the policy on the machine

Use endpoint-managed settings, meaning a managed settings file deployed to the machine that runs the job. This is the remaining choice for `--bare` jobs.

## Credentials that trigger the fetch

Besides `CLAUDE_CODE_OAUTH_TOKEN`, the eligible credentials are a Team or Enterprise OAuth login, a directly configured API key, and a `user_oauth` Anthropic profile. The profile counts from Claude Code v2.1.257 onward, unless it sets a `base_url` other than the Anthropic API. Moving the job to Workload Identity Federation or to an `apiKeyHelper` script doesn't solve the problem, since neither causes Claude Code to fetch settings.